**I installed the Zoom plugin for Claude, and I believe its web Video SDK skill keeps concepts, working code and API reference in separate folders. Is that how it's laid out?**

Yes, and there is a troubleshooting folder as well. The video-sdk/web skill of the partner-built Zoom plugin (anthropics/knowledge-work-plugins), which covers the Zoom Video SDK for Web, has four folders:

- `concepts/` holds the SDK architecture pattern and a 4-level singleton hierarchy navigation guide.
- `examples/` covers session join, video rendering, screen share, event handling, chat, command channel, recording, transcription, React hooks and framework integrations.
- `troubleshooting/` contains `common-issues.md`, a quick diagnostic workflow.
- `references/` contains `web-reference.md` (API hierarchy, methods, error codes) and `events-reference.md` (all event types).